**Q: My Claude Code hook only cares about git commands. I assume the script has to start on every Bash call and exit early if the command isn't git?**

That assumption is out of date. Claude Code 2.1.85 added a conditional `if` field for hooks, which filters when a hook runs. The field uses permission rule syntax, so a value for git commands looks like this:

```
Bash(git *)
```

Put that value in the hook's `if` field and Claude Code applies the filter itself. The benefit is less process spawning overhead, because the condition decides whether the hook runs at all instead of leaving the check to your script.